A participant may get in touch with a study site after the 30-day follow-up has ended, describing a health problem that could be linked to the intervention. In that case the event still goes on record as an adverse event. Two conditions apply: the participant contacts the site, and the event is potentially related to the intervention. Anthropic's clinical-trial-protocol skill, which drafts preliminary trial protocols for drugs and devices, sets out this handling under the heading "Late-Onset Events".